Energy, revenue and failures are the three measures summarised when a user asks the Monta plugin for Claude to show recent Monta charging sessions over a period. The sessions themselves are displayed together with that summary. In this EV charging plugin from the Claude marketplace, the command that does so is `/charges`.